To learn how many tokens a Claude API message request contains, a Rust program doesn't have to assemble a second request by hand. The beta Rust SDK converts existing message params into a count request with `MessageCountTokensParams::from(&params)`. That value then goes to the counting method, so the whole call reads `client.messages().count_tokens(MessageCountTokensParams::from(&params))`, where `client` is an `anthropic::Client`.